**`model_context_window_exceeded`**

`model_context_window_exceeded` is a stop reason, one of the values that report why a response ended. The Anthropic Python SDK added it as a new stop reason in version 0.119.0, released on 2026-07-23. It was the single feature listed for that release, which fell between 0.118.0 (2026-07-22) and 0.120.0 (2026-07-24).